To keep a self-hosted Claude Managed Agents worker (beta) on an idle session with no time limit, Python takes `None`, TypeScript takes `0`, and Go takes `new(time.Duration)`. A finite wait is also written differently per language: five minutes is `anthropic.Ptr(5 * time.Minute)` in Go, `300_000` in TypeScript and `300` in Python. Whatever the value, time the session spends idle with a `requires_action` stop reason is excluded from the count. These values go to the `EnvironmentWorker` option called `max_idle` in Python, `maxIdleMs` in TypeScript and `MaxIdle` in Go.